Marcus builds the event site for a museum that hosts curator talks as Zoom webinars. The speakers like to rehearse before the audience arrives, and he wants the site to tell a rehearsal apart from the real broadcast.

Zoom webinar hosts can run a practice session before a webinar starts, and attendees cannot join yet while it is running. According to the Meeting SDK webinars reference in the Zoom plugin of anthropics/knowledge-work-plugins, an app built on the Zoom Meeting SDK detects this state through the `meeting-status-changed` event. A `payload.status` of `'practice'` means a practice session, and `'webinar'` means the webinar is live.

```javascript
client.on('meeting-status-changed', (payload) => {
  if (payload.status === 'practice') {
    console.log('In practice session - attendees cannot join yet');
  } else if (payload.status === 'webinar') {
    console.log('Webinar is live');
  }
});
```

Marcus branches his interface on those two values.